**Q: My desk gadget talks to Claude's desktop app over Bluetooth. When nothing is going on in Claude, how can it tell a quiet link from a broken one?**

Watch for heartbeat snapshots, the JSON messages that summarize current session state in the Hardware Buddy BLE Protocol. The Claude desktop apps send a snapshot whenever something changes, and they also send a keepalive every 10 seconds, so a healthy link keeps delivering messages even when Claude is idle. If your device receives no snapshot for about 30 seconds, it should treat the connection as dead. A timer that restarts with each snapshot is enough to apply that rule.